**Classifier results in Claude's pull request comment**

**Classifier results** is the part of Claude's comment on a pull request where a Claude Approvals classifier's answer appears. That answer, a reply to a question about the change such as how risky it is, helps decide who has to approve. There is an exception to the display: an answer doesn't show under that heading when a `reuse` condition reads it. Claude Approvals is in public beta for Team and Enterprise organizations.